A retired engineer who writes a history blog wants Claude Max but finds the price steep. He is about to email customer support to ask for a coupon code.

That request won't succeed. Anthropic has no standard discounted pricing for its individual Claude plans, which are Pro, Max and Ultra, and its Support team cannot issue one-off discounts or coupons. There are no standing discounts available on request. Anthropic does occasionally run limited-time promotions, and these are typically announced through its official channels when they are available. His best move is to follow Anthropic's official social media accounts or sign up for its newsletter so that he hears about special offers. Meanwhile, the free version of Claude is open to anyone in a supported location at claude.ai.